Who runs the servers and the DNS for websites hosted through the Opus Growth plugin? According to the plugin's Claude marketplace listing, Opus Growth runs both, and the hosting is its own rather than a third party's. The listing covers this under its heading on hosting and managing websites, and the hosting service is called AI Server.